**Choosing a tool to automate skill evaluation in Claude Code**

Refining one skill step by step within a Claude Code conversation calls for the skill-creator plugin. Checking a skill that is distributed as part of a plugin calls for `claude plugin eval`. Either tool takes over the work of comparing with-skill and without-skill runs. Pick with the file format in mind, because test cases written in skill-creator's `evals/evals.json` format can't be swapped with the format that `claude plugin eval` uses.